**Session resource `id` in Claude Managed Agents**

The `id` field (`ID` in the C# and Go SDKs) identifies one resource, such as a mounted GitHub repository, on a Claude Managed Agents (beta) session. Its value looks like `sesrsc_01ABC...`. You use it for updates, for example when rotating a repository's authorization token. It is returned when the session is created, and it can also be obtained from `GET /v1/sessions/{session_id}/resources`, which lists the session's resources.